A coworking space's chat widget answers members from a short house-rules text. The developer currently pastes the rules into the question string and gets answers with no pointer back to the wording.

Citations in the Claude Messages API solves this once the rules move into their own `document` block with citations enabled, followed by a text block with the question. In Python:

```python
client = anthropic.Anthropic()

response = client.messages.create(
    model="claude-opus-5-6",
    max_tokens=1024,
    messages=[
        {
            "role": "user",
            "content": [
                {
                    "type": "document",
                    "source": {
                        "type": "text",
                        "media_type": "text/plain",
                        "data": "Doors open at 7. Calls belong in the booths.",
                    },
                    "title": "House Rules",
                    "context": "Current rules for members.",
                    "citations": {"enabled": True},
                },
                {"type": "text", "text": "Where can I take a call?"},
            ],
        }
    ],
)
print(response)
```

The plain text goes in `source.data` with media type `text/plain`. The `title` and `context` fields are optional; the model receives them, but only the text in `source` can be cited.